`multiagent_20261001` is a type for the `multiagent` block in a Claude Managed Agents (beta) agent definition, and it brings three approaches under one agent. The agent can delegate tasks to subagents, write dynamic workflows (programs that run many agents in the background), and consult an advisor model for guidance. None of the three excludes the others, and each can be turned on or off separately. Amazon Bedrock does not offer this type.